The most common cause of silently wrong results from the Datadog API, in the view of the `datadog-api` skill's reference in Anthropic's claude-tag-plugins repository, is confusing timestamp units. Milliseconds belong in the `/api/v2/query/timeseries` body. A v2 filter object is flexible and takes Unix milliseconds, ISO-8601, or relative values such as `now` and `now-1h`. Seconds are what v1 endpoints generally expect, as in the host mute body below, where `<unix_s>` means Unix seconds.

```
POST /api/v1/host/{name}/mute
{"end":<unix_s>,"message":"..."}
```